**Verifying that the binder skill is ready**

Two checks show that the binder-design skill is in place. One is a question typed into Claude Code, "which skills do you have?", whose answer should name the skill. The other is a self-test that is run a single time:

```bash
python3 ~/life-sciences/binder-gauntlet/scripts/sequence_profile.py --self-test
```

Both come after adding Anthropic's life sciences marketplace and installing the plugin, which is called `binder-gauntlet`:

```
/plugin marketplace add anthropics/life-sciences
/plugin install binder-gauntlet@life-sciences
```